Meeting preparation, deal follow-up and record updates are three requests an advisor can give Claude, which then works directly against the firm's live CRM data. That claim comes from the Claude marketplace listing for the Wealthbox connector, which links Claude to Wealthbox, a customer relationship management system made for wealth management firms and financial advisors.